Fatima is new to the pager at a food-delivery company. Knowing why checkout is failing helps her only partly: she needs to be told what to change, and how to back out if it makes things worse.

Investigation in the claude-tag-oncall plugin for @Claude Tag in Slack leans towards fixing. A confirmed finding comes with a concrete fix proposal in five parts: what, where, expected effect, how to verify, and how to undo. Once the fix has been run, whether by Claude or by a person such as Fatima, the plugin has Claude check the same signal again and show before/after. When Claude can't act, the plugin has it hand over the exact steps and name who could run them, so Fatima knows what must be done and whom to ask.